**The conditions that trigger `requires_action`**

`requires_action` is set as `stop_reason.type` on `session.status_idle` when two things hold in a Claude Managed Agents (beta) session: a tool call still waits on you, and the session has no other work left. The event's `stop_reason.event_ids` lists those waiting calls. With async tools, the agent can carry on while a call is unanswered, so the second condition may be met much later or not at all. In such sessions, respond to each call when its own tool call event arrives.